When a Message Batch misbehaves, a few questions narrow down the cause. Has someone canceled it? Does each request use a model that the Message Batches API supports? Is the whole submission within 256 MB? The last question has a recognizable symptom: an oversized batch request might be answered with status 413 and the error `request_too_large`.